**Handing over more documents after plant setup**

During setup, the Claude for Manufacturing plugin's onboarding skill takes whatever documents a user has to hand, so that it asks only what they don't answer. A user may come back later with additional ones and say "here's more". The effect on the stored plant profile is limited to two things under the config profile contract (`config-profile.md`). Values change only where the new documents were confirmed to change them, and new rows are added under the profile's heading `### Documents read at setup`.